Setting up the stack for the first time, a DevOps engineer hits two snags: the sandbox image he built locally will not load, and he is unsure what encrypted gateway connections require.

The openshell-policy reference in anthropics/claude-quickstarts recorded both on NVIDIA OpenShell 0.1.2's docker driver.

Bare image names are pulled. This flag resolves against OpenShell's community registry and fails:

```
--from shs-openshell-policy
```

The image name to use is `localhost/shs-openshell-policy:latest`.

With gateway TLS on, the docker driver needs three settings, which supply the client certificate that each sandbox's supervisor presents to the gateway:

```
guest_tls_ca
guest_tls_cert
guest_tls_key
```

The reference handles both findings in its repository, and the OpenShell items from that run are written up for OpenShell's maintainers in `ISSUES.md`.